Dana runs several add-ons in Claude Code while working on a mobile app. One of them has stopped doing its job, the session carries on as normal, and she has been switching them off one by one to find the culprit.

Claude Code reports the failure itself. When a mod's hook, the function that handles an event, fails, one line names the mod, the event, and the reason:

```
my-mod: tool.call hook skipped: threw Error: boom
```

Reading left to right, `my-mod` is the mod at fault, `tool.call` is the event it was handling, and `threw Error: boom` is why Claude Code skipped the hook. Throwing is one way to fail; timing out and returning a result of the wrong shape are the others.

Where the line appears depends on the session, so Dana shouldn't expect it in the same place every time.